A plant accountant sees utilities running 12% over budget and 12% above the prior period. He has to decide whether either gap calls for a closer look.

The variance-analysis skill in Anthropic's finance plugin (repository anthropics/knowledge-work-plugins) recommends a different percentage threshold for each comparison type:

| Comparison type | Percentage threshold |
|---|---|
| Actual vs Budget | 10% |
| Actual vs Prior Period | 15% |
| Actual vs Forecast | 5% |
| Sequential (MoM) | 20% |

MoM means month over month. Each comparison also has a dollar threshold, which is organization-specific, and the trigger in all four cases is "Either exceeded".

The 12% budget gap is above 10%, so it triggers investigation regardless of its dollar size. The 12% prior-period gap is below 15%, so it triggers investigation only if its amount exceeds the dollar threshold his company has set.